**Which branch does Claude Managed Agents read repo skills from, and how often does it refresh them?**

It reads them once and never refreshes them within a session. The scan of `.claude/skills` happens at session start, against the repository state checked out at that moment: the branch or commit set as `checkout` on the `github_repository` resource, or the default branch if there is none. To try a skill that lives on a feature branch, set `checkout` to that branch.

Commits pushed while the session runs are not picked up, so an updated skill requires a new session. A repository added to a session that is already running is not scanned either. All of this applies to cloud sandboxes, the only kind that supports `github_repository` resources.